**Which folder answers which Zoom Video SDK for Web question**

Method signatures and event types for the Zoom Video SDK for Web are in `references/` (`web-reference.md`, `events-reference.md`). Quick diagnostics are in `troubleshooting/common-issues.md`. Working code sits in ten files under `examples/`: session join, video rendering, screen share, event handling, chat, command channel, recording, transcription, React hooks and framework integrations. Architecture is explained in `concepts/`, through `sdk-architecture-pattern.md` and the 4-level navigation guide `singleton-hierarchy.md`. These four folders make up the Zoom plugin's video-sdk/web skill.